Returned `thinking` blocks under `between_tools` on Claude Sonnet 5.5 hold summaries of the notes the model writes between tool calls, for notes longer than a sentence or two. They appear even though this setting has no up-front thinking. Include them unchanged with the rest of the assistant turn in your next Claude API request. Each block passed back supplies the model with the full note it wrote rather than the summary.